A freelance developer named Tomás is building a desktop tool for an event producer. His plan was to join a second Zoom call from the same running client while the first call stays open, and he wants to know whether that design is sound before he writes more code.

The Zoom plugin for Claude, a partner-built plugin in the anthropics/knowledge-work-plugins repository, speaks to this in the reference on multiple meetings within its meeting-sdk skill. According to that reference, in most SDK/client integrations a single Zoom Meeting SDK client instance is designed around one active meeting session at a time. The wording is "most" integrations, so it describes the usual design and not every case. For Tomás, the practical reading is that he should plan on one client instance holding one live meeting, and not count on it carrying a second call alongside the first.